The Workflow tool needs only one definition to cover both states of an orchestration mode, the Claude API session switch for default fan-out to parallel subagents. In Anthropic's Python example, its description holds the opt-in rule and also the standing consent to author and run a workflow for every substantive task without asking first. That consent is valid only while the mode is on. Sending the exit notice restores per-request opt-in:

```python
MODE_EXIT = (
    "Orchestration mode is off. The Workflow tool's standard opt-in rule applies again."
)
```